**Can I leave `anthropic-version` off simple Compliance API reads?**

*I'm building a small HTTP wrapper around Claude's Compliance API and want the fewest headers possible.*

Keep it. Every endpoint under `/v1/compliance/*` takes `anthropic-version` on every request. When the header is missing, some endpoints return a 400 `invalid_request_error` and the others process the request as version `2023-06-01`.

If your organization uses a Compliance Access Key or an Admin API key, the wrapper sends requests to `https://api.anthropic.com` with two headers:

```bash
-H "x-api-key: $ANTHROPIC_COMPLIANCE_ACCESS_KEY" \
-H "anthropic-version: 2026-10-21"
```

The key travels in `x-api-key`. Organizations on Claude Platform on AWS or Claude Models on Google Cloud (Anthropic managed) don't create these keys and use their platform's base URL and credentials.